**Q: Workspace is linked, bucket is attached. As far as I know the customer has nothing left to do or learn. Right?**

Not quite. After you link an Enterprise Frontier Safeguards (EFS) workspace to a customer who holds their own bucket, tell them four things:

1. Safety Cases are theirs to catch and answer. Anthropic doesn't notify them and you can't respond for them, so they set up alerts for new files and reply with a response file.
2. New objects may be slow to show up in their bucket.
3. If they need more time on a Safety Case, they tell you before its 7-day response period ends.
4. On Claude Platform, their Transcripts omit your system prompt, tool definitions, MCP server definitions, and output schemas.